**`Anthropic::Client.new(open_telemetry: false)`**

`Anthropic::Client.new(open_telemetry: false)` builds an Anthropic Ruby SDK client with OpenTelemetry tracing turned off. The `open_telemetry:` option accepts two kinds of value: a hash, which supplies settings such as `tracer_provider:` and `traces:`, or the boolean `false`, which disables tracing for the client being created. Because the option is given to the constructor, the choice is made client by client.

```ruby
require "anthropic"

quiet_client = Anthropic::Client.new(open_telemetry: false)
```